**Meeting minutes: quarterly look at old Security posture attestations**

*Present:* Dana, Wei, Oluchi

**Item 1. An attestation with no name.** Wei found an attestation on the Security posture page in claude.ai that was made by a colleague whose account has since been deleted. Dana listed what an attestation's fields normally contain: the control, the value, when it was made, any end date, and the attester's account, plus in some cases a copy of an automatic or information-only control's current value from the moment of attesting. After an account deletion, Anthropic keeps those fields without the person's account. The comment, meaning the written answer saved with the attestation, is kept as well.

**Item 2. Finding out who attested.** Oluchi suggested the Activity Feed, which can hold a separate record of who attested. That record outlives the account. It is also not deleted when the attestation is cleared or replaced, or when the organization is deleted. Wei asked whether the feed could serve as a backup of the comment. It cannot, because the record never includes the comment.

**Item 3. Expired attestations.** Dana had assumed that several attestations past their end dates were no longer stored. Oluchi corrected this: fields and comment are both kept after the end date, and likewise when an attestation ends automatically. The organization's custom conversation retention period passing does not remove them either.

**Action.** Wei will check the Activity Feed for a record of who made the attestation in item 1.